**What kinds of tasks is Claude Cowork meant for?**

Anthropic's deployment guide recommends Claude Cowork when the output is a deliverable rather than an answer. That means research, analysis, or a finished document, deck or spreadsheet built from many sources. For this work Cowork has folder access, enterprise connectors, the browser, skills, scheduled tasks and plugins.

Three projects illustrate the fit in the guide. One turns a folder of customer interview transcripts into a themed findings doc. Another builds a competitive landscape from a dozen vendor sites and their recent announcements. The third is a scheduled Friday-morning task, such as a weekly revenue report, that pulls metrics from connected tools and drops a formatted brief into a shared folder.